Function is section 2 of the dossier template in binder-gauntlet, Anthropic's skill for designing and checking de novo miniprotein binders. It rests on a superposition test against the complex of the target with its natural partner or a known ligand. The test is reported as a clash volume or a clashing-atom count, a footprint overlap fraction, and a "predicted blocker yes/no" call given for each design.